**Can we keep our organization webhooks after enabling CMEK? And what happens to them if our key stops being usable for a while?**

You can keep them. Organization webhooks (beta) stay available on the Claude API when you use customer-managed encryption keys (CMEK) on Claude Platform.

The key that matters for your second question is the one on your Default Workspace. For as long as Anthropic can't use that key, organization webhook endpoints that depend on it lose their events. If your systems act on those webhook events, account for that loss whenever the Default Workspace's key is unusable to Anthropic.